A product team that wants a usability test of a live app, a prototype or a design can run one from a Claude chat. The Claude marketplace carries a plugin for this purpose, described with the line "Run AI-powered usability tests on any live app, prototype, or design and get actionable insights, all from your chat". That plugin is TheySaid.